An open-source maintainer uses Claude to write changelogs into a file tool and wants two things from a Python script: the text scrolling by in the terminal, and the finished arguments afterward.

The Claude API's Python SDK covers both. With fine-grained tool streaming on (`"eager_input_streaming": True` in each definition in `tools` that needs it), the input arrives unbuffered. Each `input_json` event carries a fragment in `partial_json`:

```python
with client.messages.stream(
    max_tokens=65536,
    model="claude-opus-5-6",
    tools=tools,
    messages=messages,
) as stream:
    for event in stream:
        if event.type == "input_json":
            print(event.partial_json, end="", flush=True)
    final_message = stream.get_final_message()

for block in final_message.content:
    if block.type == "tool_use":
        print(block.input)
```

`stream.get_final_message()` is called inside the `with` block. The complete input is then `block.input` on each content block of type `"tool_use"`. Because the API hasn't validated it, and a `max_tokens` stop can truncate it, the script checks before writing the file.